**Q: Our GC wants us more cautious, and we're also doubling severance. What would each of those edits do in claude-for-legal's employment plugin?**

Both appear as examples in the employment-legal `customize` skill. For a move in risk posture from middle to conservative, the sample explanation Claude gives reads: "I'll flag more terminations for escalation, recommend more protective release language, and be stricter on restrictive covenants."

On severance, the example changes the framework from 2 weeks per year to 4 weeks per year. The stated effect is that `/termination-review` uses the new baseline in its severance calculations.

Risk posture is its own group in the practice profile, while the severance framework sits under termination review. The skill handles one change at a time, so make them as two edits through `/employment-legal:customize`.